A bug report lands at a board-game publisher: "The rulebook agent's shell tool is flaky. It ran without asking at 9:00 and stopped for approval at 9:05." The developer checks the configuration and confirms that nothing changed in between.

This is how the `auto` permission policy in Claude Managed Agents (beta) works. The server evaluates every call before it runs, and it considers context such as the tool, the call's input, the agent's earlier calls, and your intent, meaning what you asked for. Two calls to one tool can therefore end differently. A call determined safe is allowed as under `always_allow`. One with no determination waits for approval as under `always_ask`. A call evaluated as high-risk is denied.

The client should read `evaluated_permission` on each tool-use event and answer those marked `"ask"` with a `user.tool_confirmation`. If every call to that tool must pause, `always_ask` is the policy to set.